Whether a teacher receives Claude Docs and Design pages or Word documents comes down to one condition: can the current conversation make Design pages? If it can, the teacher gets Claude Docs and Design pages; if not, Word documents are the fallback. Either way, the plan, student materials and observation template are editable, printable and delivered in one output turn. This is the delivery rule of Anthropic's `k12-lesson-plan-creation` skill for K-12 teachers.